Claude Opus 5.5 and Claude Sonnet 5.5 were already generally available in AWS GovCloud (US) when Anthropic announced the arrival of Claude Mythos 5.2 there on November 30, 2026. Claude Mythos 5.2 had different terms: U.S. public sector security teams had to apply through Anthropic's Cyber Verification Program, and access was for eligible, verified teams.